Before a MultiVI model is created for multiome (RNA plus ATAC) data, the MuData object is registered by stating which layer holds each modality's counts, which batch key to use if any, and which modality each setting belongs to. In Anthropic's bio-research plugin, the scvi-tools skill names `"counts"` for both layers and assigns the optional batch key to `"rna"`. The method that does the registration is `scvi.model.MULTIVI.setup_mudata`.

```python
scvi.model.MULTIVI.setup_mudata(
    mdata, rna_layer="counts", atac_layer="counts", batch_key="batch",
    modalities={"rna_layer": "rna", "batch_key": "rna", "atac_layer": "atac"}
)
```